**The MCP server dropdown for my Managed Agents session shows public connectors but not my tunnel. Do I need to scroll past the catalog?**

Scrolling down won't help, because tunnels appear at the top of that Claude Console dropdown, above the public connector catalog. An MCP tunnel, in research preview on Claude Platform, connects a workspace to your private Model Context Protocol servers, and the **MCP server** list shows the ones that meet two conditions: the tunnel is in the session's workspace, and it has at least one active certificate.

If yours is absent from the top, check both. Make sure the session was created in the tunnel's workspace, and then confirm that one of the tunnel's certificates is active.